**`Artifact` tool output for the publish action**

The `Artifact` tool in the TypeScript Agent SDK returns `ArtifactOutput`, a union whose first branch describes the publish action. That branch always has `url`, the address of the published page, and `path`, the local path that was published. `updated` is true when the publish redeployed an artifact that already existed. `warnings` is an array of strings holding any advisories raised at publish time.

```typescript
// publish branch of ArtifactOutput (other optional fields omitted)
{
  url: string;
  path: string;
  warnings?: string[];
  updated?: boolean;
}
```